`bluesky-editorial-experiment` is a skill within the Bluesky Posts Skills plugin, which Automations.app makes and lists in the Claude marketplace. It designs a content experiment for Bluesky that is small in scale and reviewed by a human. The design it produces includes a defensible comparison, decision rules and integrity checks. Like the plugin's other workflows, it is instruction-only and does not post.